**Briefing: What the canvas-design Skill Means by Art**

*Subject.* The canvas-design skill, published in Anthropic's anthropics/skills repository on GitHub, instructs Claude to write a design philosophy and then express it on a canvas. This briefing covers the standard it sets for the result.

*Principles.* The philosophy follows six essential principles: visual philosophy, minimal text, spatial expression, artistic freedom, pure design and expert craftsmanship. Pure design states that the task is to make art objects and rules out documents with decoration. Artistic freedom requires the philosophy to leave creative room, since the next Claude is the one that interprets it visually.

*Scope.* Sophistication is expected for any type of content. A request tied to a movie, game or book does not relax it, and Claude is told never to lose sight of the idea that the piece should be art and not cartoony or amateur.

*Method.* Claude is to treat the abstract design "as if it were a scientific bible," borrowing from systematic observation. That means a dense accumulation of marks, repeated elements or layered patterns, together with sparse, clinical typography and systematic reference markers that hint at a diagram from an imaginary discipline. Simple phrases or details, placed subtly, anchor the piece, and the color palette is limited and cohesive. The skill acknowledges a paradox here, because analytical visual language is used for ideas about human experience. The intended effect is an artifact that seems to prove something ephemeral can be studied, mapped and understood.

*Finish.* The work should look human-crafted instead of AI-generated, as if a person at the top of their field spent countless hours on it. Claude must double-check for overlaps and confirm that the formatting is flawless.